**Q: Is there any claude.ai export that has the uploaded files in it?**

There is one: an organization-level export. It is the only claude.ai export that includes the contents of project knowledge files (files uploaded to a project's knowledge) and of conversation attachments, and only a workspace owner can request it.

The export that you make as a member, whether you fetch it by signing in from the import wizard in Claude Desktop on third-party (3P) or download it from claude.ai and choose the file, leaves those file contents out under a claude.ai security policy. If you need an export with the contents and aren't an owner, the request has to come from someone who is.